# Existing policies that don't carry over to Claude Tag

Claude Tag brings Claude into Slack, and several controls an organization already has stop short of it. The explanation is often the path that a request takes.

**IP allowlist and tenant restrictions.** Both are available to a Claude organization on the Enterprise plan. A message that someone sends Claude in Slack reaches Anthropic from Slack's servers, not from the sender's network, so neither control covers it. They remain in force for the organization on claude.ai, for example when an Owner changes Claude Tag settings. To limit who can message Claude in Slack, an Owner uses the workspace restriction toggle: **Restrict to roles with Claude Tag access** on Enterprise, or **Restrict to your organization** on Team.

**The web search capability setting.** This option in claude.ai admin settings governs claude.ai chat. Channel sessions aren't affected by it, and nothing else turns web search off for them. Searches execute on Anthropic's servers instead of in the channel sandbox, which puts them outside Domains entries and egress settings. They add no new route out of the sandbox, since search requests travel to Anthropic the same way the session's model traffic does.

**Slack session length.** The organization's Slack session-length policy is not enforced on Claude Tag.

**Hosting arrangements.** Claude Tag runs on Anthropic's first-party service. It isn't available through third-party deployments.

**Branding conventions.** The Claude app keeps its fixed name, @-handle, and avatar in Slack. A workspace has no setting to rename it.